**Scheduling a meeting on behalf of one Zoom user**

Scheduling a meeting for a particular Zoom user takes that user's ID or email, an OAuth access token sent as a Bearer token, and a JSON description of the meeting. Seven fields make up that description in the Zoom plugin's example: `topic`, `type`, `start_time`, `duration`, `timezone`, `agenda` and `settings`. The ID or email goes into the URL of a POST request:

```javascript
`https://api.zoom.us/v2/users/${userId}/meetings`
```

This is Step 3, "Create Meeting for User", of the "User and Meeting Creation Chain" in the Zoom plugin from Anthropic's knowledge-work-plugins repository.